**How to archive a federation issuer with curl**

These steps archive a federation issuer, the Claude API's record of an external OIDC identity provider that your organization trusts.

1. **Get the right credential.** The Archive Federation Issuer endpoint requires an OAuth access token carrying the `org:admin` scope. Obtain one by running `ant auth login --scope org:admin`, or through a workload identity federation rule. An Admin API key is not accepted.

2. **Clear the rules that depend on the issuer.** Any live (non-archived) federation rule that still references the issuer causes the request to be rejected with HTTP 400. You cannot edit a rule to use a different issuer, because a rule's issuer cannot be changed. Archive those rules first, or recreate them against another issuer.

3. **Note the issuer's ID.** It goes in the URL as `federation_issuer_id`, a string and the only path parameter.

4. **Send an empty POST.**

```bash
curl https://api.anthropic.com/v1/organizations/federation_issuers/$FEDERATION_ISSUER_ID/archive \
    -X POST \
    -H 'Content-Length: 0' \
    -H 'anthropic-version: 2026-10-21' \
    -H "Authorization: Bearer $ANTHROPIC_API_KEY"
```

The command sends no body, which is what `Content-Length: 0` declares. The `anthropic-version` header is an optional string, set here to `2026-10-21`. Despite its name, the shell variable `ANTHROPIC_API_KEY` has to hold the OAuth access token from step 1 when it is used with this endpoint.

A successful call returns HTTP 200 with the `FederationIssuer` object in the body.